The auto-subtitle reference of the quickdesign skill (in anthropics/claude-plugins-community) lists four requests that call for adding subtitles in post-production with `quickdesign video subtitle`. The first is burned-in captions on a UGC (user-generated-content style) reel, TikTok or Reels content. The second is karaoke-style highlighting that moves word by word. The third is multi-language transcription with custom font or color styling, and the fourth is text overlay that matches the spoken audio.